The S&P Global earnings-preview-beta report template, found in the anthropics/financial-services repository, divides the report into four parts. Page 1 is the cover and thesis. Page 2 carries consensus estimates, themes and news. Pages 3-5 hold the figures, both charts and tables, which are numbered sequentially and begin under the heading "Financial & Competitive Analysis". The report closes with a part titled "Appendix: Data Sources & Calculations".